# FAQ: Bringing a Second EKS Cluster onto the Claude API

*These questions come up when a team already authenticates one EKS cluster with Workload Identity Federation (WIF), where a pod trades its Kubernetes-projected token for a Claude API access token, and now adds a staging cluster.*

**Can the new cluster share the existing federation issuer?**
No. A federation issuer is Anthropic's record of who signs the tokens, and every EKS cluster has its own OIDC issuer, so each cluster gets its own registration. EKS publishes its signing keys at a public JWKS endpoint, which is why discovery mode is the setting to use:

```json
{
  "name": "staging-eks-uswest2",
  "issuer_url": "https://oidc.eks.us-west-2.amazonaws.com/id/...",
  "jwks": { "type": "discovery" }
}
```

The `issuer_url` has to be identical to the `iss` claim in that cluster's tokens.

**Where do we register it?**
In the Claude Console, go to `platform.claude.com/keys/workload-identity`, click **Connect workload**, and pick the **AWS** tile. The wizard takes you through the issuer, a service account and a federation rule. The Admin API accepts the same values.

**Should we widen the production rule so that staging matches too?**
Give staging its own rule. Production, staging and development should each have a distinct federation rule, with a `match` block as narrow as the workload permits.

**Does our Python application code change for staging?**
It doesn't have to, provided the Pod spec carries the federation settings. The Anthropic SDK picks up `ANTHROPIC_IDENTITY_TOKEN_FILE`, `ANTHROPIC_FEDERATION_RULE_ID`, `ANTHROPIC_ORGANIZATION_ID`, `ANTHROPIC_SERVICE_ACCOUNT_ID` and `ANTHROPIC_WORKSPACE_ID` on its own when they are set, so the client needs no arguments:

```python
import anthropic

client = anthropic.Anthropic()
```

The staging Pod spec then supplies staging's rule ID in `ANTHROPIC_FEDERATION_RULE_ID`.